**What are the two IDs on `ccr_agent_proxy_credential_rotated`? I'm new to Claude Tag and can't tell which one is current.**

The Activity Feed records this event when the secret of a Claude Tag Bundle credential is replaced outside the Claude Tag API. It shows the credential's `id` on both sides of the change:

* `previous_credential_id` is the `id` before the change.
* `credential_id` is the `id` after the change.

If you keep records keyed on the earlier ID, move them to the value in `credential_id`. Replacing a secret is one of the few changes whose events differ between claude.ai and the API (beta, Claude Enterprise only), and for some replaced secrets the event doesn't hold the Bundle's `id` in `profile_id`.